**Where `budget_tokens` should stay during a migration**

A project that converts its Claude API calls to adaptive thinking shouldn't strip the thinking budget from every request. Two models have no adaptive mode to switch to: Claude Haiku 4.5 and the deprecated Claude Opus 4.5. For them, the only way to think is extended thinking, which pairs the `"enabled"` type with `budget_tokens`. The budget comes out once the call is pointed at a model with adaptive thinking, such as Claude Sonnet 4.6.